**Got a 200 deleting a service account from the default workspace. So it's out now, right?**

No. When the Claude API's Delete Service Account Workspace Member endpoint (`DELETE /v1/organizations/workspaces/{workspace_id}/service_accounts/{service_account_id}`) targets a service account's implicit default-workspace membership, the one it holds without an explicit membership row, the request returns 200 but is a no-op. The membership persists exactly as before.

The response body won't reveal this either: it carries `type: "service_account_workspace_member_deleted"` and repeats the two IDs you named in the request. Treat a 200 on the default workspace as acceptance of the request, not as proof that access was lost. If the account had an explicit default-workspace row instead, deleting it reverts the account to the implicit `workspace_user` membership.